**Q: Why do my custom tools seem to queue up behind each other? I'm on Go, using the session tool runner for Claude Managed Agents with async tools, and some calls are slow.**

The SDK's session tool runner, which executes custom tool calls for your client, handles one call at a time. With async tools or subagents, raise `max_concurrent_calls`, provided that your tools can safely overlap. If two calls must not run together, leave the setting alone.

Slow calls also face a time limit: the runner gives each custom tool call 325 seconds. In Go you can change that figure with `ToolTimeout`. The runner exists in Python and TypeScript too, with the same 325 seconds. For a client that real users depend on and whose calls need longer, start from the reference custom tool loop instead.